**Choosing among Setup, SessionStart and InstructionsLoaded hooks in Claude Code**

Claude Code hooks are handlers that run automatically at lifecycle events. Three events relate to how work begins, and each fits a different need.

**You want a job that runs only when you ask for it.** Pick `Setup`. It serves one-time dependency installation and scheduled cleanup that a CI pipeline or script triggers explicitly.

**You want initialization in each session.** Pick `SessionStart`. Per-session work doesn't belong in `Setup`.

**Your plugin needs an npm dependency to be present.** `Setup` by itself isn't enough, as it doesn't fire on every launch. Have a hook or skill look for `${CLAUDE_PLUGIN_DATA}/node_modules` at first use and run `npm install` if it finds nothing. Plugins distributed through a marketplace may be able to drop this step: when Claude Code caches such a plugin, it installs eligible Node.js package dependencies on its own.

**You want to see which instruction files enter Claude's context.** Pick `InstructionsLoaded`. It fires when a `CLAUDE.md` or `.claude/rules/*.md` file is loaded. Eagerly loaded files trigger it at session start. Lazily loaded files trigger it later, for instance when Claude accesses a subdirectory holding a nested `CLAUDE.md`, or when a conditional rule with `paths:` frontmatter matches. On Claude Code v2.1.346 or later, Claude reading `AGENTS.md` directly fires it too.

**You want to stop an instruction file from loading.** `InstructionsLoaded` can't do that. It runs asynchronously for observability and offers neither blocking nor decision control.